**Briefing for administrators: the browser built into Claude Cowork**

*Subject.* Anthropic announced on August 26, 2026 a browser that Claude operates itself inside Claude Cowork on the Claude desktop app.

*Enterprise plans.* The built-in browser became available to Enterprise customers on the day of the announcement, and admins could begin turning it on for their organization from that date. The control is in Organization settings → Cowork → Built-in browser.

*Other plans.* For Pro, Max, Ultra, and Team, the announcement described a rollout over the coming week in the Claude desktop app on macOS, Windows, and Linux (in beta). On those four plans the browser is on by default once it reaches a user. Giving Claude a task that involves a website is enough to make it open.

*Risk.* Prompt injection is an attack in which instructions hidden in a webpage try to redirect Claude. Anthropic states that the built-in browser carries the same prompt injection risks as any AI agent that acts in a browser.

*Safeguards.* The protections are the ones used by the Claude in Chrome extension, and they include checks that compare Claude's actions with what the user asked for. In Anthropic's words, "Those measures meaningfully reduce the risk but can't eliminate it, so we recommend starting on sites you trust."